**What's the overall order of operations for HTTP auth with mcp-publisher?**

HTTP authentication to the official MCP Registry, which is in preview, takes three steps:

1. In your server project directory, generate a file named `mcp-registry-auth` from a public/private key pair. It holds a proof record such as `v=MCPv1; k=ed25519; p=${PUBLIC_KEY}`.
2. Host that file on your domain at `/.well-known/mcp-registry-auth`, for example `https://example.com/.well-known/mcp-registry-auth`.
3. After the file is being served, log in with `mcp-publisher login http`.

The order matters because the Registry fetches the file itself during login. It expects a `200 OK` response and does not follow redirects. If it cannot use the endpoint, login fails with `token exchange failed with status 401`.